Compaction on demand, the Claude API feature whose requests carry a top-level `compaction` parameter, produces requests that cannot serve as prompt cache keep-alives. A keep-alive is a replay of an earlier request with `max_tokens` set to 0, sent to refresh the 5-minute cache. When that replay still includes top-level `compaction`, the API rejects it. A compaction request should therefore never be the one that gets re-sent to keep the cache warm.